A `/big-bets` run in Claude Code, where Claude searches for and ranks high-value jobs in a cloud session, can take extra input after it begins. Open the cloud session once it has started and attach your project's bills and usage data to help Claude find more jobs. Claude can also draw on the connectors you've set up. To direct it to a particular connector, name that connector in a message in the session. The command is in public beta on some plans and unavailable under the HIPAA configuration.